`CMA_STORE__ALLOW_UNENCRYPTED_CREDENTIALS` (file key `store.allow_unencrypted_credentials`) is `false` by default. Set to `true`, it lets a self-hosted Claude Managed Agents server on `store.backend: postgres` start without `store.credentials_encryption_key`, the key that encrypts stored credentials. The server then writes credentials to the database in plain text. The key remains necessary in four cases: the database has ever had one, the deployment uses Docker Compose, `git.allowed_hostnames` is set, or OAuth credentials are stored without a secret manager.